**Building an allowlist: Opus, Sonnet and Haiku IDs**

*Config author, brief:* I need exact Opus, Sonnet and Haiku model IDs supported for the pattern where my code resends a refused Claude request to a different model.

*Answer:* Six IDs across those three families are supported:

- Claude Opus: `claude-opus-5-6`, `claude-opus-5-5` and `claude-opus-5`
- Claude Sonnet: `claude-sonnet-5-6` and `claude-sonnet-5-5`
- Claude Haiku: `claude-haiku-5-5`

The pattern detects `stop_reason: "refusal"`, sends the request to a second model, and keeps the conversation there. It matters particularly for `claude-haiku-5-5`: Claude Haiku 5.5 has no server-side fallback, so a retry in your own code is how one of its refused requests reaches another model. Several Claude Fable and Claude Mythos models are supported as well.